The fallback credit beta on Claude Platform (header `fallback-credit-2026-07-01`) lists ten supported models. The feature prices a retry of a refused request on another model at cache read rates when the retry sends the refusal's token. The list is:

- `claude-fable-5-2`
- `claude-mythos-5-2`
- `claude-fable-5-1`
- `claude-mythos-5-1`
- `claude-fable-5`
- `claude-opus-5-6`
- `claude-opus-5-5`
- `claude-opus-5`
- `claude-sonnet-5-6`
- `claude-sonnet-5-5`

Cache read prices are set per model and aren't the same for all of them.